**Q: I'm the owner of our Claude Team organization. People have built some good skills and want them listed in the directory for everyone. What do I need to turn on?**

The setting is called Publishing, and it determines whether people in your organization can publish to the directory. Go to Organization settings > Plugins & skills and open the "Policy" tab. Set Publishing to either Open or Requires review; both values let people publish skills to the directory.

On Team and Enterprise plans, skills that colleagues publish to the organization are listed in the "Your organization" tab of the Skills directory. Skill sharing is a different setting, which covers sharing skills and plugins with specific colleagues without publishing to the directory.